**Listing and archiving service accounts in Go**

Archiving an organization's service account is a POST to /v1/organizations/service_accounts/{service_account_id}/archive that answers with an `*anthropic.ServiceAccount`. The Anthropic Go SDK method for it is `client.Organization.ServiceAccounts.Archive`, and the account ID is its only argument besides the context. To enumerate the accounts, a GET to /v1/organizations/service_accounts yields `*pagination.PageCursor[anthropic.ServiceAccount]`, which is the job of `client.Organization.ServiceAccounts.List`.

```go
// query is an anthropic.OrganizationServiceAccountListParams
page, err := client.Organization.ServiceAccounts.List(ctx, query)

archived, err := client.Organization.ServiceAccounts.Archive(ctx, serviceAccountID)
```